**Catch-up triggers for organization webhooks**

A catch-up is the review you run to find what missed events would have told you, in organization webhooks (Claude API, beta). It belongs on a regular interval, once a day for example. Three occasions also call for one outside that interval:

- You add event types to an endpoint for the first time.
- Your endpoint has had an outage.
- You have turned an endpoint back on.